**The hard case in an effort sweep sample**

The sample for a Claude API effort sweep (the requests replayed at each `output_config.effort` setting) should contain at least one case known to be hard. Effort curves, which show quality and cost across settings, are flattest on easy tasks. Higher effort earns its cost in the hard tail of a workload, so a known difficult case gives the sweep a chance to show that benefit.